**Finding a fuller starting configuration for a coding agent**

Tomás is a platform engineer who manages infrastructure with Terraform. He has already created a bare agent, and he now wants a worked configuration in which the agent has more pieces attached to it.

The `coding-agent` example in the GitHub repository anthropics/terraform-provider-anthropic fits that goal. It lives in `examples/managed-agents/coding-agent` and creates a Claude Managed Agents agent with MCP servers, a vault, a skill, a memory store and a custom tool. The directory contains the `backend-conventions` skill, a `SKILL.md` file of house rules for a backend monorepo. By comparison, the Managed Agents `quickstart` example creates only an environment and an agent.

Like the repository's other examples, `coding-agent` is a complete configuration that can be copied and run. Before running it, Tomás needs an API key or profile for the target workspace.